To avoid being asked again which platform is a household's book of record, an advisor can paste a standing instruction into Settings → General → Instructions for Claude. The wording is: "For the [household] household, treat [system] as the book of record for portfolio holdings and performance. Don't ask me to choose again for this household." The advisor has to do the pasting, because Claude cannot write to those settings and may not claim or offer to. Offering this text first, ahead of the first call to the chosen platform, is required by the portfolio-rebalance-review skill in Anthropic's Claude for Financial Advisors plugin.